**What should `onlisttools` return?**

MCP App view, own JSON Schema. Bare array or wrapped?

**Answer:** Wrapped: an object with a `tools` array of definitions. This TypeScript example defines one app tool that Claude can call to change a shopping list, with a `name`, `title`, `description` and JSON Schema `inputSchema`:

```ts
app.onlisttools = async () => ({
  tools: [
    {
      name: "add_item",
      title: "Add item",
      description: "Add an item to the shopping list that is open in this view.",
      inputSchema: {
        type: "object",
        properties: { name: { type: "string", description: "The item to add" } },
        required: ["name"]
      }
    }
  ]
});
```

Pair it with an `oncalltool` handler that checks arguments, because the handlers don't validate them, and pass `{ tools: { listChanged: true } }` as the second argument to the `App` constructor. App tools aren't available in every organization or conversation.